`read:org_audit` is one of two routes by which an Enterprise Admin API key can read who made a Security posture attestation. The other route is holding `read:compliance_user_data` and `read:compliance_org_data` together. Security posture is a Compliance API record, and with either option the key sees the identity of the attester only where the endpoint returns it for the organization.